Yuki keeps a single constant, 8000, in the config of her chess-coaching app and uses it for both the output limit and the reasoning allowance. Claude Opus 4.5 (`claude-opus-4-5-20251101`) never gets to analyze a game, because the Claude API returns a 400 `invalid_request_error` that begins:

```text
`max_tokens` must be greater than `thinking.budget_tokens`.
```

Her app uses extended thinking, the deprecated setting with a fixed thinking budget. This error occurs when the budget is equal to or larger than `max_tokens` and interleaving, which is thinking after tool results, isn't in effect. Equal values fail, and that is what her shared constant produces.

She can raise `max_tokens` or lower the budget. Splitting the constant into two values solves it:

```json
{
  "max_tokens": 12000,
  "thinking": {"type": "enabled", "budget_tokens": 8000}
}
```